**Python MCP server. How does my tool tell Claude Code how far along it is?**

Call the MCP Python SDK's `report_progress` method: `await ctx.report_progress(...)`. Define the tool with `async def`, import `Context`, and add a `ctx: Context` parameter, which the SDK fills in. Pass an integer or decimal showing the work done so far; it must go up every time.

```python
from mcp.server.mcpserver import Context

@mcp.tool()
async def install_on_tablets(version: str, ctx: Context) -> str:
    """Install a software version on all 12 tablets."""
    for tablet in range(1, 13):  # tablets 1 to 12
        await install(version, tablet)  # takes about a minute
        await ctx.report_progress(tablet)  # send a progress update
    return "All 12 tablets have the new version."
```

Each update resets Claude Code's idle timeout timer.